Mei, a junior web developer, knows that she forgets material that she only reads. She is choosing a course about how AI behaves and wants one in which each idea is followed by a chance to try it.

The Claude Academy course "AI Capabilities and Limitations" is arranged in such pairs. Each of its four core topics has a lesson named after the topic, and a "Try It Out" lesson on the same topic comes directly after it:

- "Next Token Prediction", then "Try It Out: Next Token Prediction"
- "Knowledge", then "Try It Out: Knowledge"
- "Working Memory", then "Try It Out: Working Memory"
- "Steerability", then "Try It Out: Steerability"

That makes eight lessons across the four topics. Mei decides to take one pair per evening at academy.claude.com.